Up to three requests may go to a colleague when a Claude API workload trades its legacy workspace key for a service account key. One always applies: create the service account key. The other two apply only if a new service account is needed: create that account at `platform.claude.com/keys/service-accounts`, the Claude Console's Service accounts page, and add it to the workspace. The person who handles all of them is an organization admin.